**Q: A client handed me a check for half of what's on their GoHighLevel invoice. I believe the Invoices & Payments for GoHighLevel plugin can log a partial payment like that. Can it?**

Yes, that is the job of the `record-payment` skill. In MakeBox's Invoices & Payments for GoHighLevel plugin for Claude, this skill notes on a GoHighLevel invoice that the customer already paid outside of it, either fully or in part. A check is one of the cases its description names, along with cash, bank transfer and payment on another terminal. Your half payment by check fits, since it is partial and was made outside the invoice.